**Empowering lawyers rather than replacing them**

Equipping lawyers, not substituting for them, was the stated purpose behind the Anthropic legal team's adoption of Claude. The team was described as "not replacing lawyers" but as "pushing out the frontier of what's possible," and as giving lawyers "the skills and tools they need to get their best work done." Those words belong to Mark Pike, a product lawyer and Associate General Counsel at Anthropic, quoted in the company's December 8, 2025 article about how its legal team uses Claude.